After Anthropic raises the minimum supported version of the Claude Science desktop app, members on older versions get no replies from Claude until they update. If the organization has switched off background update checks, admins need to tell members to update from inside Claude Science. The config.toml setting behind that situation is:

```toml
[update]
auto_update = false
```

Macs that open Claude Science in its own window need version 0.1.69 or later for this key. The standalone app has closed and is no longer downloadable; access stopped on December 16, 2026, or January 8, 2027 for Enterprise.